**Longer effective memory for single agents**

Single agents are becoming able to keep effective memory over much longer horizons, thanks to recent context management advances such as compaction. Anthropic says this is reducing a limitation that can push teams toward multiple agents: the case where an agent routinely consumes large amounts of context while its performance gets worse. In that case context pressure may be the bottleneck, according to Anthropic's January 23, 2026 article "Building multi-agent systems: When and how to use them."